# Troubleshooting Agent Skills in the Claude API

Agent Skills are folders of instructions, scripts, and resources that Claude loads through the `container` parameter of the Messages API. These entries cover problems a developer may meet while integrating them.

**"I can't tell whether my model supports Skills."** Compare the model ID with the supported set: `claude-haiku-4-5-20251001`, `claude-haiku-5-5`, `claude-sonnet-4-6`, `claude-sonnet-5`, `claude-sonnet-5-5`, `claude-sonnet-5-6`, `claude-opus-4-5-20251101`, `claude-opus-4-6`, `claude-opus-4-7`, `claude-opus-4-8`, `claude-opus-5`, `claude-opus-5-5`, `claude-opus-5-6`, `claude-mythos-preview`, `claude-mythos-5`, `claude-mythos-5-1`, `claude-mythos-5-2`, `claude-fable-5`, `claude-fable-5-1`, and `claude-fable-5-2`.

**"My code puts every Skill we have into each request."** Count the entries in the `skills` list. The ceiling is 20 per Messages API request, so a longer list has to be cut down to the Skills that the request needs.

**"I can't download a skill version on Microsoft Foundry."** The call `GET /v1/skills/{skill_id}/versions/{version}/content` is unsupported on Foundry. This is a platform limit and not a mistake in your code.

**"Skills aren't available on my Foundry deployment."** Check how the deployment is hosted. On Microsoft Foundry, only deployments hosted on Anthropic offer Agent Skills.

**"The Skill list shows entries I never uploaded."** The List Skills endpoint of the Skills API includes Anthropic's pre-built Skills alongside your custom ones. Use the `source` parameter to filter the results by where the Skills come from.